If confidentiality is breached in a trial, the authority to notify depends on the regime: the Office for Civil Rights (OCR) under HIPAA and the supervisory authority under GDPR. The sponsor and the institutional review board also receive a report, as do participants if identifiable, and mitigation measures are put in place. This breach procedure closes Section 10.3 of the clinical-trial-protocol skill in Anthropic's anthropics/life-sciences repository.